**When the `Terminating`-pod procedure applies**

The `Terminating`-pod procedure covers self-hosted Claude Managed Agents sessions on Kubernetes whose sandbox no longer exists. Minutes after a session ends, the dispatcher, the component that starts sandboxes on Kubernetes, deletes it, leaving the regular stop lookup with nothing to find. The procedure opens by listing sandbox pods with their nodes:

```bash
kubectl -n cma get pods -l anthropic.com/role=sandbox -o wide
```

It already contains the work item force-stop and the credential replacement, so omit those two steps of the regular sandbox stop once you've finished it.